Priya runs a translation service, and she suspects that some replies came from a different model than the one her code asked for. Her own logs store only the model name that she sent.

OpenTelemetry tracing in the Claude API and the Anthropic SDK answers this. Each Messages request gets a span, a trace record of that step, named `anthropic.messages.create`. Four attributes identify the call:

- `gen_ai.operation.name` is `chat`.
- `gen_ai.request.model` is the `model` in the request.
- `gen_ai.response.model` is the model that served the request.
- `gen_ai.response.id` is the response's `id`.

Priya filters for spans where the two model attributes disagree. A mismatch has two causes: the request used a model alias, or a fallback model served it. She then uses `gen_ai.response.id` to match each span to the reply she stored.